**A long wait before a long document arrives**

A slow response with unusually high output token use on a big writing request can come from double drafting: much of the deliverable is written once in the model's thinking and a second time as the actual answer. A complete rewrite of a long document is a typical request where this might happen. The behavior belongs to Claude Fable 5.1 running at `xhigh` effort and, even more so, at `max` effort.